**Is read-only GitHub access for Claude Tag Enterprise-only?**

No. Anthropic makes it available on both Team and Enterprise plans, according to its changelog entry of December 7, 2026. The feature is used in Slack, where people ask Claude about a GitHub repository that Claude is not allowed to change through that access. Setting it up is an admin's job: the admin picks Read-only for the repository under Organization settings > Claude Tag > Claude's access. A Team plan organization therefore has the same option as an Enterprise one.